# Anatomy of a Get Token Usage Over Time response

The Claude API's legacy usage report, `GET /v1/organizations/analytics/usage_report`, serves Claude Enterprise organizations that hold a key with the `read:analytics` scope. New integrations should use `GET /v1/organizations/analytics/usage` instead. Its successful response nests in three layers.

**The envelope.** A 200 response is an object with five fields. `data` is the array of time buckets, `data_refreshed_at` marks the newest data refresh that the request reads, `has_more` and `next_page` handle paging, and `organization_id` names the organization.

**The bucket.** A time bucket covers one interval. It has an inclusive `starting_at`, an exclusive `ending_at` and a `results` array. Intervals without data still appear, with an empty `results` list.

**The row.** Each entry in `results` is a usage row. This excerpt shows its measures:

```json
{
  "cache_creation": {
    "ephemeral_1h_input_tokens": 0,
    "ephemeral_5m_input_tokens": 0
  },
  "cache_read_input_tokens": 0,
  "output_tokens": 0,
  "requests": 0,
  "server_tool_use": {
    "web_search_requests": 10
  },
  "uncached_input_tokens": 0
}
```

Three token counts are plain numbers: `uncached_input_tokens` for input processed without the cache, `cache_read_input_tokens` for input read from it, and `output_tokens` for generated tokens. The fourth, `cache_creation`, is an object that divides cache-creation input tokens between `ephemeral_1h_input_tokens` and `ephemeral_5m_input_tokens`.

Two further values count activity. `requests` gives the number of API requests and can be null; for sandbox or code-execution events it counts execution spans, not HTTP requests. Web searches sit one level down, in `server_tool_use.web_search_requests`, which reads 10 above.